Priya runs the platform team at a logistics company. A contractor's project has ended, and she wants the credential he used for calling Claude shut off permanently, with no chance of anyone switching it back on later.

The Claude API has an endpoint for this, called Revoke API Key. It is a POST request that carries the key's ID in the path:

```
POST /v1/organizations/api_keys/{api_key_id}/revoke
```

Calling it turns the API key off for good. That matches what Priya wants, but it also means she has to be sure before she sends the request, because a revocation can't be undone. She checks that the ID in the path belongs to the contractor's key and not to one that her production services still depend on, and only then makes the call.